"Can we promise this will be up all winter?" asks the manager of a ski resort, whose developer plans to let Claude check lift status through tools on the resort's private network.

The feature that fits the connection is an MCP tunnel on Claude Platform, which links a workspace to private Model Context Protocol (MCP) servers. It can't back that promise, though. MCP tunnels are in research preview on the Claude API and are provided "as-is": Anthropic makes no uptime, support or continuity commitment, and it may modify or discontinue them at any time. The underlying transport depends on a third-party network provider, Cloudflare, which makes no availability commitment for it.

To try the feature, the developer requests access through the form at https://claude.com/form/mcp-tunnels.